"Could people ask an AI what was said in the call, and what gets produced if they do?" A construction site coordinator puts this to the contractor who wrote her firm's Windows meeting tool on the Zoom Meeting SDK. Her foremen often lose track of details during long planning calls.

The contractor points to `QUERY`, one of the AI Companion features in the Zoom Meeting SDK for Windows. `QUERY` provides AI Q&A about the meeting, which is the asking she has in mind. The asset it generates is a transcript. That differs from `SMART_SUMMARY`, whose asset is a summary document.

In code, the contractor calls `GetMeetingAICompanionController()` on the meeting service, then `GetMeetingAICompanionQueryHelper()` on that controller to get the `IMeetingAICompanionQueryHelper`. AI Companion features require the feature to be enabled in Zoom account settings, host privileges for starting features, and a meeting in progress (`MEETING_STATUS_INMEETING`).